To run exactly the custom Agent Skill files you just updated, a Claude Messages API request needs that version's ID in its `container`, alongside the `code_execution_20250825` tool. The ID comes from uploading the Skill's directory as a new version. In Python, the directory is gathered by `files_from_dir`, imported from `anthropic.lib`, and the upload method is `client.skills.versions.create`.

```python
from anthropic.lib import files_from_dir

client = anthropic.Anthropic()
skill_id = "skill_01AbCdEfGhIjKlMnOpQrStUv"

new_version = client.skills.versions.create(
    skill_id=skill_id,
    files=files_from_dir("financial_skill"),
)

response = client.messages.create(
    model="claude-opus-5-6",
    max_tokens=4096,
    container={"skills": [{"type": "custom", "skill_id": skill_id, "version": new_version.id}]},
    messages=[{"role": "user", "content": "Use updated Skill"}],
    tools=[{"type": "code_execution_20250825", "name": "code_execution"}],
)
```